A recipe assistant's error handler decides what to do by searching exception text for words like "thread". The approach is brittle, and it crashed once when a failed response had an unexpected shape.

The assistant uses message threads, the Claude Messages API beta (`message-threads-2026-08-12`) that keeps a conversation on the server between turns. Thread failures carry a code in the error body at `error.details.error_code`, such as `thread_not_found`. In the Python SDK, catch `anthropic.APIStatusError` and read that path defensively:

```python
import anthropic

def error_code(e: anthropic.APIStatusError) -> object:
    body = e.body if isinstance(e.body, dict) else {}
    return ((body.get("error") or {}).get("details") or {}).get("error_code")
```

The function returns `None` when `e.body` isn't a dict or a level is missing, so the handler itself never fails. The caller then compares the result with the thread codes and chooses to replay the conversation, stop threading, or re-raise.